Placeholder rule 7 in the Compliance API's daily Security posture check governs stand-in records keyed on the control alone. They serve row 9 (stored `accepted_risk`, `attestation` `null`, and `status` `passed`, `matches_profile`, or `exceeds_baseline`), row 11 (your store lacks an attestation as Failed) and row 15 (most likely cleared). While such a placeholder is unresolved, flag nothing more for its control. Resolve it when a newer activity arrives, the attestation shows, or two runs in a row fit another row.